Testers want to see a fresh edit to an audit preparation Skill right after it is uploaded, while the finance team's live agent has to keep running the approved release. Enterprises using Agent Skills on Claude Platform meet both needs by splitting the rule per environment. Production gets pinned, specific versions. Development and testing use latest versions, which is the recommended way to validate a change ahead of promotion.